`zoho-books-reconcile.md` is the Zoho Books reconciliation reference of the month-end-prep skill in Anthropic's Small Business plugin, which lives in the GitHub repository anthropics/knowledge-work-plugins. It is a sibling of two other ledger references, `quickbooks-reconcile.md` and `xero-reconcile.md`. All three share the same close sequence and produce the same packet. Two things differ for Zoho Books: the reads that Claude performs and the "needs attention" signal. They differ because the Zoho Books connector exposes different data from the other two.